**Runbook: keeping inline signing keys current for Claude API federation**

**Applies to:** Kubernetes clusters registered with Anthropic as a Workload Identity Federation (WIF) issuer using `"type": "inline"` JWKS. This mode is for clusters whose issuer URL, for example `https://kubernetes.default.svc.cluster.local`, cannot be reached from the public internet.

**Why the task exists.** In `inline` mode Anthropic never contacts the `issuer_url`. It only checks that the URL equals the `iss` claim in the presented JWT. The keys it validates against are the ones you pasted, so keeping them current is your job.

**When to run it.** Run it whenever the cluster rotates its service account signing key. That seldom happens, typically only during a cluster upgrade. From the rotation until the new JWKS is pushed, token exchanges fail with a signature error.

**Steps.**

1. From inside the cluster, fetch the current keys:

   ```bash
   kubectl get --raw /openid/v1/jwks
   ```

2. The output is wrapped as `{"keys": [...]}`. Take what is inside the `keys` array and leave the wrapper behind.

3. Update the federation issuer so that it has this shape:

   ```json
   {
     "name": "onprem-k8s",
     "issuer_url": "https://kubernetes.default.svc.cluster.local",
     "jwks": {
       "type": "inline",
       "keys": [{ "kty": "RSA", "kid": "...", "n": "...", "e": "AQAB" }]
     }
   }
   ```

**When the runbook does not fit.** A cluster whose issuer is publicly reachable should not be on inline keys. Register it with `"jwks": {"type": "discovery"}`.